Efficiency measures, in Anthropic's Enterprise AI Transformation Guide, document time saved and productivity improvements in an AI pilot. The guide's illustrative examples are reducing contract review time from 2 hours to 30 minutes and enabling customer service agents to handle 13.8% more inquiries per hour. Quality metrics ensure that AI outputs meet organizational standards, and the example measures given are 95% accuracy in data extraction, error rates below 5%, and first-pass approval rates for AI-generated content.